Two engineers at a parking-permit vendor are configuring the token that their login server will present to `auth.claude.com`. One has the identity provider's settings open and asks what audience to type in.

In Sign in with Claude (beta), this token is a client assertion: a short-lived JSON Web Token (JWT) that your identity provider issues. Its `aud` claim must be the **Expected audience** shown on your app's **Client authentication** tab, so the engineer copies it from there.

The back end sends the JWT in the `client_assertion` field, together with `client_assertion_type`. The Python constant for the type is:

```python
JWT_BEARER = "urn:ietf:params:oauth:client-assertion-type:jwt-bearer"
```

This applies to apps that authenticate with an assertion. An app with a client secret sends `client_secret` in place of those two fields, and a public client leaves them out.